Roughly USD 200/month at current volume is the cost that a sample narrative attaches to gross margin falling from 62% in February to 60% in March 2024 at Cascade Candle Co. The cause given is beeswax from a new supplier running about 8% higher than the previous one, which the narrative calls "not alarming, but worth a conversation with them or a price comparison before next order." Putting a dollar amount on shrinking margin, in addition to the percentages, is a practice recommended by the worked profit-and-loss example in the month-end-prep skill of Anthropic's Small Business plugin.